**Type string and name for the text editor tool on Claude 4+?**

Use `text_editor_20250728` as the `type` and `str_replace_based_edit_tool` as the `name`. That type applies to Claude 4 and later models. The tool lets Claude view and modify text files through commands that your application runs. A Messages API request in the Python SDK looks like this:

```python
client = anthropic.Anthropic()

response = client.messages.create(
    model="claude-opus-5-6",
    max_tokens=1024,
    tools=[{"type": "text_editor_20250728", "name": "str_replace_based_edit_tool"}],
    messages=[
        {
            "role": "user",
            "content": "There's a syntax error in my primes.py file. Can you help me fix it?",
        }
    ],
)
```

The two strings have separate jobs. The dated `type` identifies the version of the tool, while the `name` is what appears in the `tool_use` blocks of the response when a file operation is requested.